Jun, a mobile developer, patches a reported flaw in his editor, then forgets to go back to the browser and close it out. He also loses time pasting the issue's description from one window into another. The Claude Security connector is made for this workflow. Claude Security is the beta vulnerability scanner in Claude.ai for Claude Enterprise accounts, and each issue that it reports is called a finding. With the connector, an engineer can pull up a finding in Claude or Claude Code, fix it, and resolve it in the same session. Jun asks for the finding inside Claude Code, works through the patch there, and resolves the finding before he ends the session.